Does the eval even run today? That question should be settled before anyone studies a Claude API evaluation suite in depth, since eval-quality conversations surprisingly often revolve around code that no longer executes. Either of two things answers it: a recent results file, or one pass through the whole eval on a handful of cases. This is the end-to-end trial that opens an eval audit.